Someone at a plant who wants to source around a supplier that caused a defect might say "a supplier caused this, find us an alternate." They could equally say "run the supplier escape chain" or "supplier escape to alternate source." With Anthropic's Claude for Manufacturing plugin, those phrasings, and any other request with the same aim, are the ones intended for the skill called `supplier-escape-to-alternate-source`.